Blocks of `type: "fallback"` appear in `response.content` when a Claude API request uses server-side refusal fallbacks (the beta `fallbacks` parameter). There is one for each model that ran and declined that turn. Each marks a switch point: `block.from.model` names the model that declined and `block.to.model` names the one that continued.

```typescript
for (const block of response.content) {
  if (block.type === "fallback") {
    console.log(`${block.from.model} declined; ${block.to.model} continued`);
  }
}
```

This TypeScript loop prints nothing for sticky turns, which a fallback model serves without any `fallback` block.